**Are the regular leaked-token steps off limits for research preview tunnels? I heard they need a totally separate process.**

They still apply in one situation. Take a Claude Enterprise research preview MCP tunnel whose page says "Use connect tokens for this tunnel" or shows a **Beta token**. Specific responses exist for an exposed Beta token, Tunnels API key, cluster, host or Owner's account. For anything else, first see whether a compromise case applies, and if one does, follow the procedure for a compromised MCP tunnel.

Otherwise, use the standard steps for one kind of exposed token: an Owner revokes it, the certificates and tokens are checked, and, for a connect token only, new ones are deployed. Clusters or hosts that use a revoked connect token disconnect until they get a new one.